**What's the smallest thing I can save today that lets me audit the Access Transparency log months from now?**

Save a checkpoint that you have verified. In the Access Transparency transparency log (beta, read through the Compliance API), a checkpoint is a short text document that commits to every entry so far through a Merkle tree root hash. It carries a signature from one or more of the log's signing keys, and Anthropic publishes a new one whenever your organization's log grows. Holding one lets you later demand proof that the current log still contains everything that checkpoint covered, unchanged and in the same order. It protects the entries it covered, so keep your last verified checkpoint somewhere durable and update it as you verify newer ones.